**If my prompt makes it past Claude Platform's screening, is the answer guaranteed to arrive complete? I pictured a single gate at the entrance.**

There's no such guarantee. The screening is done by safety classifiers, which are checks that run on requests and also on responses. When one of them declines, you get a refusal, and it can take two forms: the response ends before any output, or it ends partway through. In the first case you hold no answer at all, and in the second you hold only part of one. Either way, it's delivered as a normal response, with `stop_reason` set to `refusal`. Your app needs to detect it, and can usually get an answer by falling back to another model.